**`query_doc["embedding"]` as a ready-made query vector**

`query_doc["embedding"]` is the stored embedding of an existing MongoDB document, and the Claude Cookbook's MongoDB Atlas example for Claude Managed Agents passes it directly as the query vector for `$vectorSearch`. The Python notebook fetches the pending case `txn-review-struct` with `find_one`, then hands its embedding to `build_vector_pipeline`, the builder for the vector search pipeline. Because the vector already exists in the collection, no embedding API call is made.

```python
query_doc = coll.find_one({"transaction_id": "txn-review-struct"})
hits = list(coll.aggregate(build_vector_pipeline(query_doc["embedding"], limit=3)))
```